**Q: Strict tool use locks string values to my schema character for character, doesn't it? Asking about Claude Mythos Preview.**

Not for capitalization. On Claude Mythos Preview and models numbered 5.5 or lower, structured outputs don't guarantee the case of string `enum` and `const` values. That holds for strict tool use (`strict: true` on a tool) as well as for JSON outputs. The drift typically shows up in the first letter of a word after a space. Take this schema:

```json
{
  "type": "string",
  "enum": ["Conversation Topic 1", "Conversation Topic 2", "Conversation topic 3"]
}
```

Claude might produce `"Conversation Topic 3"` with a capital T, although the enum only has the lowercase form. You get no error and no special `stop_reason`; the response completes normally. Compare such values case-insensitively.